`events/list` is the MCP Inspector CLI method that lists every event type an MCP server offers, across all pages. Any type it leaves out because the type's `x-mcp-header` annotations are invalid is reported under `excluded`. The method belongs to the Events extension, which exists only on the 2026-07-28 protocol and later, so the command carries `--protocol-era modern` unless a catalog entry sets `protocolEra: "modern"`.

```bash
mcp-inspector --cli https://example.com/mcp --protocol-era modern --method events/list
```